**Q: I toggled fullscreen with `/tui` and Claude Code dumped me back to my shell saying it couldn't restart. We were an hour into a conversation. Is it gone?**

It's safe if you saw this wording:

```text
Claude Code couldn't restart. Your conversation is saved. Start Claude Code again and run /resume to pick it up.
```

Claude Code was restarting itself, as it does when switching to or from fullscreen rendering, couldn't launch the new process, and exited with status 1. The conversation is on disk and can continue where it stopped.

Run `claude` in your shell, enter `/resume` in the new session, and select the conversation. Should it be missing from the list, widen the session picker.